Building a beta Managed Agents text block in C# takes only the text under Claude API SDK v13 (API version `2026-10-21`). With `Text` as the last required property, the class gains a constructor for it, and the object initializer `new BetaManagedAgentsTextBlock { Text = "Hello Claude!" }` works as well.

```csharp
new BetaManagedAgentsTextBlock("Hello Claude!");
```

The v12 line `Type = BetaManagedAgentsTextBlockType.Text` must go. A `required` property with one possible value is now set by the constructor and, like `TextBlockParam.Type` before it, is a `JsonElement`.